**Q: Is there a one-question survey for product-market fit? What's the cutoff?**

That is the Sean Ellis test, one of two litmus tests for product-market fit in Anthropic's "The Founder's Playbook: Building an AI-Native Startup." You ask your active users, "How would you feel if you could no longer use this product?" If more than 40% answer "very disappointed," the guide counts that as a meaningful indicator of product-market fit.

The guide's other litmus test is the effort test. It also cautions that no single data point confirms fit, since the pattern has to hold across multiple iteration cycles.